**Our draft has three "Data:" bullets under one stage. What would Clinical Trial Forecast's copy-editing prompt do with them?**

It would have Claude merge them into one bullet and relabel it **Anchored on**, moving the per-source detail into the stage's table if there is one. Under this prompt from Anthropic's Clinical Trial Forecast skill, the grounding bullets in a stage-by-stage narrative use exactly four labels, each once per stage, in this order: **Anchored on**, **Model choice**, **Why not**, **Swing**. Several bullets with the same label always collapse into the single bullet for that label.

Older labels are renamed as follows:

| Old label | New label |
|---|---|
| *Data* | Anchored on |
| *Modeling choice* | Model choice |
| *Alternatives considered* | Why not |
| *What it does to the forecast* | Swing |